### Why predict a cost range before running?

*Writing down a predicted cost interval before a prompt experiment on our Claude app feels like ceremony. I can just compare the two bills afterward.*

Comparing bills can leave you with noise. In one prompt-cleanup experiment, both cleaned-prompt configurations appeared to cost more than the incumbent, the existing setup. Later repeats of the incumbent with an identical configuration showed a cost spread that contained both readings, so "cost more" was within noise. The pre-registered ranges gave the firm conclusion: both configurations landed above the ceilings of their 80% cost intervals, missing the prediction entirely, and the point prediction for the cleaned prompt had been a cut of about 32%. The solid finding was the missed interval, not the higher bill.